# Comparison: what happens to sessions when self-hosted Claude Managed Agents changes runtime

Self-hosted Claude Managed Agents on Kubernetes separates agents' commands from the node's kernel with a sandboxed runtime, either gVisor or Kata, and Anthropic recommends using one. Nodes that can run neither may run sandboxes under `runc`, the standard container runtime. There the kernel is shared, so a flaw in it can let an agent take control of the node and each pod on it. A change in either direction affects existing sessions, and each direction calls for a different precaution.

| | Onto `runc`, existing Amazon EKS install | Off `runc`, to gVisor or Kata |
|---|---|---|
| Effect | The chart update removes the `gvisor` class | Earlier sessions continue under `runc` |
| Precaution | Wait until you're finished with the sessions that use `gvisor` | Copy out needed files before archiving |

**Moving onto `runc`.** After the sandbox values file `cma-values.yaml` names the `runc` class, this command applies the change. It is run from the top directory of the archive for the server's release:

```bash
helm upgrade cma kubernetes/chart --namespace cma -f cma-values.yaml --wait
```

On an existing Amazon EKS install, timing matters, because this is the step at which the `gvisor` class is removed. A first install swaps `upgrade` for `install`.

**Moving off `runc`.** Switching to gVisor or Kata leaves earlier sessions on `runc`, where they still share the node's kernel. Archiving those sessions ends them. It also deletes their `/workspace` volumes, which fixes the order of work: copy out the files that you need first, and archive the sessions second.